Moving an application under Enterprise Frontier Safeguards (EFS) means updating which workspace its requests name. On Claude Models on Google Cloud (Anthropic managed), this beta feature is turned on workspace by workspace, and the Default Workspace can't use it. Start with the test requests in the setup check, and keep the same value in all later requests meant for EFS coverage. The value to supply is the new EFS workspace's ID.